Incoming control requests in the Zoom Video SDK for Windows come with a handler object: an `IZoomVideoSDKRemoteControlRequestHandler*` in `onRemoteControlRequestReceived` and an `IZoomVideoSDKCameraControlRequestHandler*` in `onCameraControlRequestReceived`. Two outcomes are booleans, `isApproved` in `onCameraControlRequestResult` and `bSuccess` in `onRemoteControlServiceInstallResult`. Remote control status has its own method, `onRemoteControlStatus`. The partner-built Zoom plugin in Anthropic's knowledge-work-plugins repository documents all five as members of the C++ callback interface `IZoomVideoSDKDelegate`.

```cpp
virtual void onRemoteControlRequestReceived(IZoomVideoSDKUser* pUser,
                                           IZoomVideoSDKShareAction* pShareAction,
                                           IZoomVideoSDKRemoteControlRequestHandler* handler) = 0;
virtual void onCameraControlRequestReceived(IZoomVideoSDKUser* pUser,
                                           ZoomVideoSDKCameraControlRequestType requestType,
                                           IZoomVideoSDKCameraControlRequestHandler* handler) = 0;
virtual void onCameraControlRequestResult(IZoomVideoSDKUser* pUser, bool isApproved) = 0;
virtual void onRemoteControlServiceInstallResult(bool bSuccess) = 0;
```